"Preparing the month-end close for review" is a fund finance use case in Anthropic's guide "The AI investment firm". The finance team saves its month-end checklist as a skill, and Claude works through that checklist using the firm's books or shadow books and the fund administrator's extracts. Claude prepares the accruals, roll-forwards, allocations, draft journal entries, variance commentary, and close report, all for the team to review.